**503 with no `error.details.error_code`**

A 503 response lacking `error.details.error_code` signals that Anthropic couldn't run its check on your customer-owned Google Cloud Storage bucket. Two Admin API requests in Enterprise Frontier Safeguards (beta) can return it: the activate request, which asks Anthropic to check the setup, and the attach request, which connects the bucket to a workspace. Wait a few minutes and try again. An error that keeps coming back is a matter for your Anthropic account team.